**Checking a stubborn process before forcing it closed**

On her Linux workstation, Yuki, an embedded systems developer, tried to stop a stalled Claude Code supervisor, the process behind the background sessions in agent view (research preview). The output of `claude daemon stop --any --keep-workers` contained `was not sent SIGKILL`, so the old process is still there.

On macOS and Linux, she first runs the stop command again. If the process remains, she inspects it:

```bash
ps -ww -o args= -p <pid>
```

Claude Code started with `daemon` is a supervisor, and only in that case does she force it to end:

```bash
kill -9 <pid>
```

Anything else she leaves alone. Then she runs `claude agents`. If it can't start a supervisor, she deletes `~/.claude/daemon.lock`.